**`"citations": {"enabled": true}` as an opt-in**

This field switches on citations for a `search_result` block, the Claude API content block for your own citable text. Without it, citations stay disabled, which is the default. The value has to be identical on all search results in one request; enabling some and disabling others returns an error. Managed Agents differs: there, every `search_result` block must include `citations`, with `enabled` set to `true`.

```json
{
  "type": "search_result",
  "source": "https://docs.company.com/guide",
  "title": "User Guide",
  "content": [{ "type": "text", "text": "Important documentation..." }],
  "citations": { "enabled": true }
}
```